**Claude Desktop's UI resource cache**

Claude Desktop caches the UI resources of MCP apps, such as widget HTML, aggressively, according to the build-mcp-app skill in Anthropic's mcp-server-dev plugin. After editing a widget's HTML, a developer has to quit the application fully and relaunch it, which forces a cold re-fetch of the resource. A full quit means ⌘Q or Alt+F4; the skill specifies that closing the window is not enough.